**Sonnet 4.6 on Pro, Max, and Ultra plans in Claude Code**

Sonnet 4.6 was removed by Anthropic from the model list for Pro, Max, and Ultra plans on December 17, 2026. Subscribers on those plans may find that `/model` in Claude Code no longer lets them select it. The model can still be used by starting a session with its full name:

```bash
claude --model claude-sonnet-4-6
```